**Project document endpoints (Compliance API)**

Get project document content, Get project document metadata and Delete project document are the endpoints in Anthropic's Compliance API for a project document, identified by `document_id`:

```
GET    /v1/compliance/apps/projects/documents/{document_id}
GET    /v1/compliance/apps/projects/documents/{document_id}/metadata
DELETE /v1/compliance/apps/projects/documents/{document_id}
```

The plain `GET` returns the document's content and detailed information. The `/metadata` path returns metadata without the content body. The `DELETE` request deletes the document for compliance purposes.